A consent dialog that shortens a long install command, hides some of its arguments, or leaves out a danger warning falls short for a Model Context Protocol (MCP) client with one-click local server configuration. Ahead of running anything that installs or configures the local MCP server, such a client MUST present the untruncated command, every argument and parameter, and a clear statement that the operation is potentially dangerous. This display requirement is set by SEP-1024, created on 2025-07-22 and kept as a historical record of the accepted design.